**`sandbox.network.allowManagedDomainsOnly`**

`sandbox.network.allowManagedDomainsOnly`, set to `true` in Claude Code managed settings, locks four network controls of Bash sandboxing against developer changes: `network.allowedDomains`, `WebFetch(domain:...)` allow rules, `network.httpProxyPort` and `network.socksProxyPort`.

```json
{
  "sandbox": {
    "enabled": true,
    "network": {
      "allowManagedDomainsOnly": true,
      "allowedDomains": ["git.example.com", "packages.example.com"]
    }
  }
}
```

If the key is not `true`, any traffic that a developer sends through their own proxy port skips the managed allowed and denied domains.